Juno, an AI health assistant for people with chronic illness, took shape during Y Combinator's Spring 2026 batch, when its two-person team had to ship fast. The Claude customer case study on Juno reports that the company onboarded more than 100,000 patients since launching in October. The same two people built the app and maintain it, using Claude Code, Anthropic's agentic coding tool.